After freezing the system prompt in her tabletop-game narrator, built on the Claude API with Claude Sonnet 5.5, a developer wants proof that this one change did its job. Other history rewrites are still in the code.

The right check is the pair diff. Preserved thinking keeps a `thinking` block valid only if everything sent before it is unchanged, and `prefix_diff.py` compares the two requests where a conversation first broke, printing one attribution line per edit. Before her fix, the output included:

```
system[0] changed at char 78
```

She regenerates that first-break pair with the fix applied and runs the script again. The fix is right when that specific line has disappeared. Remaining lines, such as `messages[2] (user) content[1] (text) removed`, belong to other edits and say nothing about whether the system prompt fix worked.